**Naming a tool so that more requests surface it**

A developer who wants one tool to turn up across many different requests should give it a descriptive name. In the Claude Agent SDK, when tool search is active, the agent finds deferred tools by running searches, and tool names are part of what those searches match. For a Slack tool, `query_slack` comes up for a narrower set of requests, while a broader set reaches `search_slack_messages`.